`client.Organization.Workspaces.ServiceAccounts.Add` adds a service account to a workspace in the Anthropic Go SDK, using POST /v1/organizations/workspaces/{workspace_id}/service_accounts and returning `*anthropic.ServiceAccountWorkspaceMember`. Its sibling `client.Organization.Workspaces.ServiceAccounts.List` sends GET to the same path and returns `*pagination.PageCursor[anthropic.ServiceAccountWorkspaceMember]`. In both signatures the string argument is `workspaceID`.

```go
client.Organization.Workspaces.ServiceAccounts.Add(ctx context.Context, workspaceID string, body anthropic.OrganizationWorkspaceServiceAccountAddParams) (*anthropic.ServiceAccountWorkspaceMember, error)
client.Organization.Workspaces.ServiceAccounts.List(ctx context.Context, workspaceID string, query anthropic.OrganizationWorkspaceServiceAccountListParams) (*pagination.PageCursor[anthropic.ServiceAccountWorkspaceMember], error)
```